**As Primary Owner, can I open employees' private artifacts from the export?**

*I can see private artifacts listed in our Claude org export, including some from a colleague who left. Since I'm the Primary Owner and they're in my export, I should have access, right?*

Being listed isn't the same as being accessible. The artifact list in a Claude organization data export for Team and Enterprise plans does include users' private artifacts, but the links grant you no access to them, even as Primary Owner. You may be unable to open private artifacts belonging to current users or to former ones, such as your departed colleague. A link opens only for an active Claude account that has access to the artifact.